Yuki's writing assistant condenses long chats into summaries and sends them back to Claude. Her code keeps every summary it ever received and adds each wherever it arrived in the history. Requests now fail with HTTP 400.

The summaries are `compaction` blocks, and the Claude API's Messages API (`POST /v1/messages`) has rules about their position and number. The value of `error.details.error_code` names the broken rule.

`compaction_block_misplaced` appears when the `compaction` block is not the first block of the conversation, or when it sits in a `system` message. `compaction_block_ambiguous` appears when `messages` holds more than one `compaction` block with content.

Yuki should send only the block that the conversation returned last, drop the earlier ones, and place that block first in the conversation, outside any `system` message.